The Claude Enterprise plan is Anthropic's plan for organizations that need advanced security, compliance controls, and AI that scales across their teams. It builds on the Claude Team plan: everything in Team is also part of Enterprise, and Enterprise adds further security and compliance features. Those additions include audit logs, custom data retention controls, the Compliance API, customer-managed encryption keys, and US-only inference.